Consistency with prior submissions strengthens a theory of the case and keeps the record coherent, but only up to a line. On the permitted side are shared key terms, an unchanged framing of the central issue, and a steady description of the opponent's theory. Past the line are copied sentences, distinctive phrases used until the tribunal notices, and verbatim arguments that go no further, since a rebuttal that replays the opening loses ground. Anthropic's brief-section-drafter skill, in the claude-for-legal repository, calls the first echoing and the second repeating, and tells Claude to echo.